**My understanding is that Code w/ Claude 2026 Tokyo was mostly in English, with interpreters covering the rest. Is that right?**

Yes, that matches how the event was set up. Sessions at Code w/ Claude 2026 Tokyo ran primarily in English, and some were given in Japanese. The Japanese ones were marked on the agenda, for example "The last mile is the spec" and "How to integrate Claude into your daily life". Live simultaneous interpretation was available throughout the event in both directions, from English into Japanese and from Japanese into English. Office hours were held in English.